**Anthropic PHP SDK 0.4.0: breaking changes**

Version 0.4.0 of the Anthropic PHP SDK (`anthropic-sdk-php`) was released on 2025-11-24 with three breaking changes. Client methods were redesigned. The `toArray()` alias to `__serialize()` was removed in favour of `toProperties()`. Services and service contracts were exposed. Alongside these, the client gained raw methods, support for raw responses and real enums.